Two problems can stop a self-hosted Claude Managed Agents server from locating a model newer than its release on the Claude API (`anthropic`) or Amazon Bedrock (`bedrock`). One is that the provider's model list can't be read. The other is specific to Bedrock, which might list the model under a different ID. Either way the failure surfaces when an agent is saved: the save is refused with `model is not supported`.